The Jitter connector's listing in the Claude marketplace states: "Everything Claude creates is a fully editable Jitter file." Jitter is a motion design platform, and the connector lets Claude build animations in it. After Claude has created something, the user opens the file in Jitter to refine it, preview it and export the content.